**Sending campaigns and automating reports from Claude**

A user who wants Claude to create and send campaigns, build automations, automate reporting or analyze performance can find a connector for those four tasks in the Claude marketplace. That connector is ActiveCampaign, and a person adds it to Claude from its marketplace page. The address of that page is claude.com/marketplace/plugins/activecampaign-connector.